**Leaf version lookup is unnecessary**

A leaf version, the field schema of an event's entry in the Access Transparency transparency log (beta), is not reported by the Compliance API's Activity Feed or by the log's proof endpoints. Only the leaf's own bytes in an entry bundle show it. A verifier works without that knowledge. It rebuilds the served event under every version whose fields include all optional fields the event has as strings, and under no other version. With no such optional field, every version qualifies. A match between the event's inclusion proof and any one rebuilt leaf hash verifies the event.